**Q: I want a second workspace on Claude Platform on AWS, created by Terraform. How is its region decided, and how do I start using it?**

The `anthropic_workspace` resource creates the workspace in the `aws_region` of its provider block. Under a block with `aws_region = "us-west-2"`, this workspace lands in `us-west-2`:

```hcl
resource "anthropic_workspace" "research" {
  name = "research"
}
```

Using it takes two configurations of the Anthropic Terraform provider. Apply the resource in the first one. Then take the new workspace's ID and set it as `workspace_id` in the provider block of the second, next to `platform = "aws"`, `aws_account_id`, and an `aws_region` equal to the workspace's region. Your very first workspace is different: it's created in the AWS Console.